**Four true/false hints for every MCP tool**

Four boolean hints are to be set on each tool in a Model Context Protocol (MCP) server. Their names are `openWorldHint`, `idempotentHint`, `destructiveHint` and `readOnlyHint`, and every one of them is given as either true or false. These hints are called annotations, and the list of four appears in the "Implement Tools" step of the mcp-builder skill that Anthropic maintains in the GitHub repository anthropics/skills.